Leila leads a small data team and likes to review how many tokens her Claude Code work consumes. She wants to see how much of it involves the prompt cache, and she had been estimating that part in a spreadsheet.

The Stats panel in Claude Code shows it. Version 2.1.221 (August 4, 2026) improved the panel to count cache tokens in its token totals, with a breakdown into four categories:

- input
- output
- cache read
- cache write

Because the totals began including cache tokens with that release, figures Leila noted from an earlier version are not counted the same way as current ones. On 2.1.221 or later, she reads cache read and cache write directly from the breakdown.